**A Slack-wide domain block in Claude Tag and what overrides it**

A domain block on the **Slack** scope in Claude Tag reaches every connected workspace and channel, but an allow at a narrower scope overrides it. If a workspace or channel allows the domain through a domain entry or a connector, Agent Proxy forwards the requests that the narrower scope allows. To keep a domain blocked across Slack, also check that no workspace or channel allows it. A `*` domain entry there counts as an allow, and so does a connector whose allowed websites include the domain.